**Filters allowed with `order_by=updated_at`**

On `GET /v1/compliance/apps/sessions/remote` in the Claude Compliance API for Claude Enterprise, `order_by=updated_at` sorts remote sessions by latest transcript activity. Besides the `updated_at.*` range parameters, it accepts one filter: `organization_ids[]`. The dependency also runs the other way, since `updated_at.*` filters work only in this order. A request that breaks either rule gets a 400. Requests in this order are also subject to a rate limit of their own.